**Q: I've been DMing Claude in Slack for months. What actually changes if I move that work to a channel with just the two of us?**

Four things change when you use your own channel with Claude Tag instead of a one-to-one DM:

- **Connections:** Claude runs with the connections an admin set for that channel, rather than your own claude.ai connectors.
- **Billing:** usage bills to the organization, rather than to your seat.
- **Memory:** what Claude learns there accumulates as channel memory, which later threads in the channel build on. DM work sits outside channel and workspace memory.
- **Scheduling:** Routines, Claude's scheduled work, can post in the channel on a schedule.

If the work needs a connection the channel lacks, such as the issue tracker or GitHub, an admin can add it.